The owner of an online bookshop has three wishes for his site. Shoppers should be able to look up titles by describing them, each product page should suggest related books, and odd entries in the catalog should stand out. He wonders whether one technique could serve all three.

Text embeddings, which represent strings as vectors of floating point numbers, fit each wish. The embeddings guide in Anthropic's Claude Cookbooks says that comparing the similarity of strings, or clustering strings by their distance from one another, allows for a wide variety of applications. It names three: search, which it notes is popular in RAG architectures, recommendations, and anomaly detection. All three rest on the same measurement, since a smaller distance between two embeddings predicts that the texts are more closely related. His first step is to embed the book descriptions, then compare or cluster them by distance.